**I run a small brand and keep wondering whether AI assistants ever bring us up when shoppers ask for advice. Is there a Claude plugin that can tell me that, and maybe look over my pages too?**

The Hermoso SEO & AI Search plugin in the Claude marketplace is listed as doing both. According to its listing, it shows whether AI assistants name, cite or recommend your brand for the questions that your buyers ask, so the check is tied to buyer questions and covers three kinds of appearance. The listing also says the plugin can audit any page, and that the audit looks at the page for search as well as for AI answers.